**Q: I have formatting rules that only make sense for one client's work. If I add them to that Project in Claude, do they replace my general rules or leak into other tasks?**

Neither happens. Project instructions apply only inside the Project where you write them, so tasks outside that Project are unaffected. They also sit on top of your Instructions for Claude, the standing rules that apply to every task you run, so both sets are in effect while you work in the Project. To edit them, go to the Project's page and look under Instructions. This lets you keep broad preferences like tone at the every-task level in Claude Cowork and put the client-specific formatting in the Project.